**Several Elicitation hooks on one request**

Elicitation hooks in Claude Code run when an MCP server requests user input mid-task, and more than one of them can match the same request. If they disagree, a decline from one hook overrides an `accept` or a `cancel` from another. For example, when one hook accepts with form values and a second hook declines, the MCP server receives `decline`.